Header values that you register for a Claude API telemetry destination, through the optional `headers` map when creating it, cannot be read back. They are write-only, so no response reveals them. What you can confirm is which headers exist for deliveries to your OpenTelemetry collector, because the returned destination object lists them by name alone. That list of strings is the `header_names` field.